`environments.NewWorkPoller` creates the poller that a Go program uses to drain a Claude Managed Agents self-hosted work queue after a webhook. The Go SDK offers no `RunOne` convenience, so claiming goes through this poller. A null `BlockMs` makes it non-blocking, and `Drain: true` stops it at an empty queue. Here `environmentID` and `environmentKey` are your own variables.

```go
poller := environments.NewWorkPoller(ctx, client, environments.WorkPollerOptions{
    EnvironmentID:      environmentID,
    EnvironmentKey:     environmentKey,
    BlockMs:            param.Null[int64](),
    ReclaimOlderThanMs: param.NewOpt[int64](2000),
    Drain:              true,
    AutoStop:           param.NewOpt(false),
})
```